**Briefing: users, equipment and records under Zoom's phone:master scope**

*Subject.* `phone:master` is one of Zoom's classic OAuth scopes, a named permission associated with a set of APIs, in this case for the Zoom Phone information of all sub accounts. This briefing draws on the scope list in the partner-built Zoom plugin within Anthropic's knowledge-work-plugins GitHub repository and covers four groups of those APIs.

*Users and calling plans.* Bulk work on users is available through Batch add users and Update multiple users' properties in batch. List calling plans reads the plans, and three APIs handle a user's plan: Assign calling plan to a user, Update user's calling plan and Unassign user's calling plan. Plans can also be assigned to a common area or to a Zoom Room.

*Devices.* Add a device and List devices are joined by Sync deskphones and List Smartphones. Firmware is handled with List updatable firmwares and with firmware update rules, which can be added, read, updated and deleted. Provision templates and line key position and settings information fall under the scope as well.

*Call content and history.* Recordings are reached with Download a phone recording and Get recording by call ID, voicemail with Download a phone voicemail and Get account voicemails, and logs with Get user's call logs. Get User AI Call Summary Detail is on the list too. The scope extends to removal, with Delete a call recording, Delete a voicemail and Delete a user's call history.

*Reports and billing.* Usage and activity are covered by Get call charges usage report, Get operation logs report and List past call metrics. Billing accounts have two read APIs, List billing accounts and Get billing account details.